**Q: Autocomplete in the Go SDK shows two MCP client beta constants. Which one?**

Choose `anthropic.AnthropicBetaMCPClient2025_11_20`. It is the Go SDK's typed constant for the beta flag `mcp-client-2025-11-20`, which turns on the MCP connector. The MCP connector is the beta Messages API feature in which Anthropic connects to a remote MCP server so that Claude can call the tools hosted there.

```go
anthropic.AnthropicBetaMCPClient2025_11_20
```

The other one, ending in `2025_04_04`, is older and deprecated, so replace it wherever existing Go code still references it. Besides the constant, the request needs the server definitions in `mcp_servers` and an `mcp_toolset` entry in `tools` for each server.